Opening `/data/reports/summary.json` with `os.Open()` and passing the result straight to an upload in the Anthropic Go SDK sends the file name `summary.json`. The directories are dropped because the opened file has a `Name()` method and the SDK keeps only the part of the path after the last `/`. A reader with neither `Name()` nor `Filename()` gets an empty file name. The content type defaults to `application/octet-stream` unless the reader has a `ContentType()` method. These rules apply to file upload parameters in multipart requests, which are typed as `io.Reader` and sent as multipart form parts.